**Reviewing a PR that strips volatile text out of our opening message and `system`. The author wants it applied to all sessions at once, since it's the fix. Approve?**

Not for sessions in progress. On Claude API models with preserved thinking, such as Claude Fable 5.2, thinking blocks are checked against the `system` prompt, `tools` and messages that produced them, and the check can't tell a fix from a bug. Changing `system`, `tools` or the opening message is an edit either way, so the reasoning after it is dropped or the request fails. Running conversations keep those values from their last successful request, with some exceptions. Ask for the PR to replay stored values for existing conversations and use the cleaned-up versions for new ones.